A new backup policy in Eon involves several decisions before the create request is submitted. The user picks a policy type, defines a resource selector, and configures schedules with their vaults and retention. Guidance through each of these steps, including the submission itself, comes from a skill in the Eon plugin on the Claude marketplace, called backup-policy-creation.